Cotality's MCP server, which brings Cotality's property and location intelligence into Claude, comes with an instruction about access. Its listing in the Claude marketplace reads "Contact support or Sales team for access." Users are therefore directed to Cotality's support team or its sales team in order to be given access to the server.